**Survey: which workloads suit Claude prompt caching**

Prompt caching cuts processing time and cost when requests to Claude repeat a prefix. Several kinds of application have that shape.

| Workload | What repeats | Benefit |
|---|---|---|
| Conversational agent | History, long instructions, uploaded documents | Lower cost and latency in extended conversations |
| Agentic tool use | Context resent at each step | Better performance over multiple tool calls and iterative code changes, where a step typically means a new API call |
| Large document processing | Complete long-form material, images included | The whole text fits in the prompt without increasing response latency |
| Interactive knowledge base | Books, papers, documentation, podcast transcripts | Users put questions to the entire document |
| Coding assistant | Relevant sections or a summarized version of a code base | Improved auto-complete and code base Q&A |
| Detailed instruction set | Instructions, procedures, examples | Room for 20+ diverse, high-quality sample answers, which can outperform the usual one or two |

After the workload is identified, the next choice in the Messages API is how to set breakpoints, the positions that mark how much of the prompt is cached.

*Automatic caching* uses one `cache_control` field at the top level of the request. The system places the breakpoint on the last cacheable block and advances it as the conversation grows. It is the starting point for multi-turn conversations, because no breakpoint management is left to the developer.

*Explicit breakpoints* put `cache_control` on individual content blocks. They fit prompts whose parts change at different frequencies. An instruction set revised monthly, followed by reference documents replaced daily, can be cached as separate prefix sections.